Inside the shared project folder at a commercial print shop sits a bundle of several company certificates plus a key file. A developer means to copy it whole into a container so that the job-queue server's connection to Claude survives the decrypting office gateway.

An image for an MCP tunnel in Claude Enterprise needs far less to trust a TLS-intercepting forward proxy. She starts in an empty directory and saves the forward proxy's certificate authority (CA) certificate there in PEM format as `forward-proxy-ca.crt`. The file must include no private key and no other CA, which rules out the bundle. Beside it goes this Dockerfile:

```dockerfile
# check=skip=InvalidDefaultArgInFrom
ARG IMAGE
FROM ${IMAGE}
COPY --chmod=644 forward-proxy-ca.crt /etc/ssl/certs/forward-proxy-ca.crt
```

`IMAGE` receives the verified published image at build time, and the `COPY` line places the certificate in `/etc/ssl/certs`.